Plugging a gap in a native asset like ETH or AVAX uses `"native"` as the `assetIdentifier`; other assets pass `asset.identifier`. The asset is further named by `asset.key`, sent as the `assetId` string, and by `asset.platform`, sent as `platform`. The wallet appears twice: `belongsTo.id` becomes `belongsToId`, and its address, `belongsTo.identifier`, becomes `thirdPartyIdentifier`. This mapping is what the tres-recon-gaps skill in the TRES Finance plugin for Claude Code uses for the `createPlug` mutation.